**Q: Isn't the mid-conversation effort beta just an Opus thing?**

No, per-message effort is in beta for ten models:

- `claude-opus-5-6`, `claude-opus-5-5`, `claude-opus-5`
- `claude-sonnet-5-6`, `claude-sonnet-5-5`
- `claude-haiku-5-5`
- `claude-fable-5-2`, `claude-fable-5-1`
- `claude-mythos-5-2`, `claude-mythos-5-1`

The beta runs on the Claude API, Amazon Bedrock, Amazon Bedrock (`bedrock-runtime`), Claude Platform on AWS, Claude Models on Google Cloud (both Anthropic managed and Google managed) and Microsoft Foundry. Coverage varies by platform, so check your pairing. The Claude API supports all ten, while Amazon Bedrock's Messages API supports Claude Fable 5.1, Claude Mythos 5.1 and Claude Opus 5.5, and Claude Platform on AWS includes neither Mythos model.